Run 1 of the Claude Code Migration Kit was a sandbox test on 2026-06-10 that ported the Python library toml 0.10.2 to TypeScript. The library comes from PyPI under the MIT license and has 5 files, 1,425 lines and zero dependencies. Its Python test suite imports internals, so the suite dies with the language. Step 6 therefore took the parity-referee path, checking the port's output against the live Python original, which is the outcome the kit's feasibility calls had predicted.